**Fastest sanity test for a Zoom Rivet integration?**

Run the quick probes from the Rivet SDK 5-Minute Preflight Runbook in the partner-built Zoom plugin (Anthropic's `anthropics/knowledge-work-plugins` repository). There are four for a `@zoom/rivet` app:

- The client starts and binds to the expected port or ports.
- Webhook verification succeeds for the subscribed events.
- One API call and one event callback complete successfully for each active module.
- The User OAuth install/callback flow works end-to-end, when applicable.

The third probe is per module, so an app running both Chatbot and Meetings repeats the API call and event callback check for each of them.